**Reference File Standards in data-context-extractor**

The Reference File Standards are part of the data-context-extractor skill, which belongs to the data plugin in Anthropic's anthropics/knowledge-work-plugins repository and generates company-specific data analysis skills from analysts' knowledge. The standards say what each reference file in a generated skill should include, and they cover three kinds of documentation: table documentation, metrics documentation and entity documentation. Each kind has its own list of fields.